To enforce the same Claude Code settings across a team that connects through Claude Models on Google Cloud (Anthropic managed), an administrator puts a managed settings file on every developer's machine. The per-machine approach is needed because this provider, in which Anthropic runs the Claude API behind the team's Google Cloud project, does not support server-managed settings.